**How to check whether one Slack channel is set up for Claude Tag**

A single request to the List Slack Channels endpoint of the Claude API's beta Claude Tag organization API answers this question, provided that you know Slack's identifiers for the workspace and the channel.

**1. Collect the two Slack identifiers.** The workspace goes in `slack_workspace_id`, which every request needs. Use the value that a channel object shows as `slack.workspace_id`, such as `T0123ABCD`, and not the workspace object's `id`. The channel goes in `slack_channel_id`. It must be a channel of that workspace, written as in `slack.channel_id`, such as `C0456EFGH`. The channel object's `id` is not the value to use.

**2. Send both as query parameters.** With curl, the `-G` flag turns each `-d` value into a query parameter:

```bash
curl -G https://api.anthropic.com/v1/organizations/claude_tag/slack_channels \
    -H 'anthropic-version: 2026-10-21' \
    -H 'anthropic-beta: experimental-claude-tag-2026-10-21' \
    -H "Authorization: Bearer $ANTHROPIC_API_KEY" \
    -d 'slack_workspace_id=T0123ABCD' \
    -d 'slack_channel_id=C0456EFGH'
```

Dropping the last line gives the ordinary call, which lists the workspace's set-up channels.

**3. Read `data`.** When the channel is set up, the array holds that channel alone. When it is not set up, the array is empty. Pagination plays no part in this lookup, because the endpoint ignores `limit` and `page` once `slack_channel_id` is present.

An empty array does not show that the channel is missing from Slack. This endpoint never lists channels that are not set up, so to learn which channels a workspace has in total, look to Slack, which holds the full list.